**Valid signature, unexpired JWT, rejected anyway**

*Odd one! The token that authenticated us to the Claude API a minute ago now fails, and it's nowhere near `exp`. What should I look at?*

Open the authentication history page in the Claude Console (`platform.claude.com/keys/workload-identity?tab=history`) and check for the reason `jti_reused`. In Workload Identity Federation, that reason means a JWT carrying a `jti` claim was presented again after it had already been exchanged. Such tokens are single-use by default, however much lifetime they have left.

A retry loop that resends a cached JWT is the usual cause. Two other situations fail the same way: an SDK refresh that rereads a token file (`ANTHROPIC_IDENTITY_TOKEN_FILE`) that has not been rotated, and a restarted process that presents a token it already exchanged.